An operations lead at a software company asks her backend engineer for a record of who joined each shared browsing session and for which support case. The co-browsing guide in the partner-built Zoom plugin (anthropics/knowledge-work-plugins) tracks all Zoom Cobrowse sessions with a function written in the app itself, which saves an entry to the app's database:

```javascript
function logCobrowseSession(caseId, userId, role) {
  const log = {
    caseId,
    userId,
    role: role === 1 ? 'customer' : 'agent',
    timestamp: new Date(),
    sessionType: 'cobrowse'
  };
  
  database.sessions.insert(log);
}
```

Each entry holds the case ID, the user ID, the role, a timestamp and `sessionType: 'cobrowse'`. A role of 1 is stored as `'customer'`, and any other value is stored as `'agent'`. The guide's authentication server calls `logCobrowseSession(caseId, userId, role)` inside the `/cobrowse-token` handler, just before it returns the token.